Remote Control is a Claude Code feature that lets you step away from your desk and keep working from your phone or from any browser. It is the option for continuing a local session on another device. Remote Control reflects a general property of Claude Code: sessions are not tied to a single surface, so work can move as your context changes.